A travel company's call center manager tries out a phone assistant. The answers are correct, but each one arrives after a short pause, and callers seem put off. He asks whether speed really matters when the content is right.

Clara Park, a software engineer on Sendbird's AI/ML team working on Delight.ai, would say it matters a great deal. In Anthropic's case study she named voice as one of the areas Delight.ai is pushing on next and said that there "latency isn't just a metric, it's the product." Latency here means the delay before a response. Her reason is that even a small delay breaks the feeling of a real conversation, so for voice agents she treats response time as the product itself rather than as a number to track.